**Finding changes to the managed agents setting**

When an organization's managed agents setting is changed, the Claude API reports the event as a compliance activity. Call `GET /v1/compliance/activities`, take the `ClaudeOrganizationSettingsUpdated` activities from the response, and look through their `updates` arrays. The earlier state is in `previous_value` and the new state is in `current_value`; either field can be `true`, `false`, null, or missing. The entry to match is the one whose `type` is `managed_agents_enabled`.